`inferenceStreamIdleTimeoutSec` is added on top of a base wait when an LLM gateway keeps a streaming response alive with pings. In Claude Desktop on third-party (3P), keep-alive pings are SSE `ping` events or `:` comment lines. As long as they arrive, a session waits at least about five minutes for model output and then the configured number of seconds more. The key is for the gateway provider only and defaults to 300. On the Code tab, 16 minutes of silence ends the session, so values above 900 add nothing there.